**What keys does a file need inside `resources` for a Claude Managed Agents session? I keep guessing between `id`, `path` and `filename`.**

None of those three guesses match. A file entry has `"type"`, `"file_id"` and `"mount_path"`. Set `"type"` to `"file"`, take `"file_id"` from the `id` of the object that `client.beta.files.upload` returned, and use `"mount_path"` for the location where the file is mounted in the session, such as `"/data.csv"`.

```python
session = client.beta.sessions.create(
    agent=agent.id,
    environment_id=environment.id,
    async_tools={"type": "enabled"},
    resources=[{"type": "file", "file_id": file.id, "mount_path": "/data.csv"}],
)
```

In this Python SDK example, `file` is the result of the earlier upload. The `resources` parameter is a list and is passed when the session is created through the beta namespace.